`claude-code-playground-mods` is the name of the local marketplace formed from the `claude-code/mods` folder of the anthropics/claude-code-playground repository. From inside that folder in a clone of the repository, add it as a marketplace, then install each Claude Code mod (a plugin with a hooks module) that is wanted. This example installs `token-weather`:

```bash
claude plugin marketplace add ./
claude plugin install token-weather@claude-code-playground-mods --scope user
```

The mods require Claude Code 2.1.287 or later.